**I collect Claude Code telemetry, and I'd like the `tool_decision` events to tell me which bash command or MCP tool was involved. Is there a switch for that?**

There is. As of Claude Code 2.1.157 (May 29, 2026), `tool_decision` telemetry events began including a `tool_parameters` field when the environment variable `OTEL_LOG_TOOL_DETAILS` is set to `1`. The field carried details such as bash commands and MCP or skill names. Set the variable in the environment where Claude Code runs:

```bash
export OTEL_LOG_TOOL_DETAILS=1
```

The addition was conditional on that variable, so upgrading alone is not enough. You need both a version at or above 2.1.157 and `OTEL_LOG_TOOL_DETAILS=1` for `tool_parameters` to be included on those events.